**Working with tabular data that arrives as a PDF**

Data is often laid out in rows and columns inside a PDF, where the meaning of a value depends on its relationship to the other entries in the table. For a developer who needs that data analyzed, sending the file to Claude through the Claude API is an option, since Claude understands both tables and the data relationships within them. Table understanding is part of Claude's PDF processing, alongside text, images, charts and document structure.